After a breaking change, two Model Context Protocol (MCP) peers may implement different versions of the same Experimental or Beta extension under an unchanged identifier, so they need a way to notice the difference. The extension should supply one by adding or incrementing a string named `revision` in its settings object. A settings object without that string stands for the extension's initial revision. On receiving an unfamiliar value, a peer should leave the extension disabled.